# Worked example: editing memory store metadata on Amazon Bedrock

A team runs Claude Managed Agents on Amazon Bedrock and keeps agent memories in a memory store. The store's metadata, a map of key-value pairs, currently reads:

```json
{
  "team": "search",
  "stage": "pilot",
  "ticket": "1042"
}
```

The team wants three edits: move `stage` to `production`, drop `ticket`, and add an `owner` key. One request to the beta endpoint `POST /anthropic/v1/memory_stores/{memory_store_id}` covers all three. The endpoint's body parameters `name`, `description` and `metadata` are each optional, so the body contains only `metadata`:

```json
{
  "metadata": {
    "stage": "production",
    "ticket": null,
    "owner": "maya"
  }
}
```

The map is read as a list of changes, and each key is handled on its own:

- `stage` is set to a string and already exists, so its value is replaced.
- `ticket` is set to `null`, so the key is removed.
- `owner` is set to a string and is new, so it is added.
- `team` is not mentioned, so it keeps the value `search`.

The metadata after the update is:

```json
{
  "team": "search",
  "stage": "production",
  "owner": "maya"
}
```

Size limits apply to this result. Once the change is made, the store's metadata may hold no more than 16 key-value pairs, with keys of 1 to 64 characters and values of up to 512 characters. Three short pairs fit easily. A store already holding 16 pairs has no room for a seventeenth, so adding a key there means also setting another key to `null`.